Facing millions of repetitive edits, a senior developer asked how anyone moves a huge codebase to another language without years of manual work. The trading firm Optiver did it for a large options trading system, going from C to C++. As Anthropic's case study on Optiver describes, engineers used Claude Code to build a tool that rewrote the code automatically, and that tool made nearly all of the roughly 10 million line changes. When tests caught a problem, coding agents fixed it. Agents also did most of the code review, with engineers checking their work. One engineer oversaw the whole project, which took several months. Optiver estimates that the same job would have taken several years just two years earlier.